The `budget` of a Claude Managed Agents (beta) scheduled deployment is the spending cap copied onto each session that the deployment starts. Changing it affects only the runs that begin after the change. A session that is already running holds on to the cap it had at its start. To raise or lower the limit for that in-progress session, change the cap through the session itself rather than through the deployment.